Curators using a museum's audio-guide scripting tool pick a model from a dropdown, and the developer needs to know which IDs belong in it. The tool runs on Claude Managed Agents (beta, header `managed-agents-2026-04-01`), so the menu should draw from the models that Managed Agents supports:

- Fable: `claude-fable-5-2`, `claude-fable-5-1`, `claude-fable-5`
- Mythos: `claude-mythos-5-2`, `claude-mythos-5-1`, `claude-mythos-5`, `claude-mythos-preview`
- Opus: `claude-opus-5-6`, `claude-opus-5-5`, `claude-opus-5`, `claude-opus-4-8`, `claude-opus-4-7`, `claude-opus-4-6`, `claude-opus-4-5-20251101`
- Sonnet: `claude-sonnet-5-6`, `claude-sonnet-5-5`, `claude-sonnet-5`, `claude-sonnet-4-6`
- Haiku: `claude-haiku-5-5`, `claude-haiku-4-5-20251001`

That makes twenty supported IDs. Two of them carry a date suffix, `claude-opus-4-5-20251101` and `claude-haiku-4-5-20251001`, and the dropdown should copy those strings in full. The other eighteen have no date in the name.